A team pressing against a Claude API limit of 2,000,000 input tokens per minute can look at how much of its input repeats. If 80 percent were served from cache, 8M cached tokens could accompany the 2M uncached ones, for 10,000,000 each minute under the same limit. Those reads still cost money, at the cache read rate, which is a fraction of the base input price. Tool definitions, conversation history, large context documents, and system instructions and prompts are the content to place in prompt caching.